**Limits on copying custom `headers` in the MCP Inspector**

Custom `headers` configured for a server in the MCP Inspector are copied onto OAuth requests to that server's own origin, with two limits. First, a header the OAuth request already sets is never replaced. Second, `Authorization`, `Cookie`, and the framing and content-negotiation headers are never copied. Requests to any other origin receive none of the custom headers.